**Q: We're enabling HIPAA on Claude Enterprise on Friday. Is there anything I should tell our members to do first?**

Tell them to save their files. Some files may not be available once HIPAA is enabled on a Claude Enterprise organization, so ask members ahead of time to save whatever they need from three places: chats, Cowork tasks, and Claude Code cloud sessions. This has to happen before the Primary Owner accepts the Business Associate Agreement, since the change can't be reversed from organization settings afterward. For a Friday switch, a reminder earlier in the week that names all three locations gives people time to collect their files.